Wanting to be thorough, a junior developer named Sam filled his team's Claude Code briefing with the complete endpoint reference, two years of release history, a folder-by-folder listing and a coding standard that the team once admired but never adopted. His reviewer asks him to trim it.

All four can go. `CLAUDE.md`, the markdown file that Claude Code reads at the start of every session, should leave out:

- full API documentation, because Claude can read the code directly;
- changelogs or history;
- anything already obvious from the file tree;
- aspirational rules that the team does not actually follow.

Every line of the file is loaded into context on every request, so each line should be worth its cost. Sam keeps what does belong: accurate commands, real conventions, a brief architecture, hard constraints and known gotchas.